**`~/Claude/Projects/`**

`~/Claude/Projects/` is the default home of the files that users add to a project in Claude Desktop on third-party (3P), with a folder for the project underneath it. This applies in Claude Desktop 20.3155.0 or later, and in Claude Desktop 19.56994.0 or later where project chats are on. The path is inside `~/Claude/`, outside the application-data directory.